`BetaMessageBatchSucceededResult` is the type of a successful result for a Message Batch on `client.Beta.Messages.Batches` in the Claude Go SDK. Message Batches process Messages API requests asynchronously, and the beta service handles those that need a beta feature. Two params types come into play before that result is read: `BetaMessageBatchGetParams` for polling the batch and `BetaMessageBatchResultsParams` for fetching its results.

```go
batch, err := client.Beta.Messages.Batches.Get(ctx, batchID, anthropic.BetaMessageBatchGetParams{})

stream := client.Beta.Messages.Batches.ResultsStreaming(ctx, batchID, anthropic.BetaMessageBatchResultsParams{})
defer stream.Close()
```